An extraction pipeline benefits from a model that does what the prompt says and leaves unstated requests alone. Precision and less thrash are the gains, and they generally mean better performance for structured extraction, for pipelines that need predictable behavior, and for API use cases whose prompts are carefully tuned. This trait is the more literal instruction following of Claude Opus 4.8. It is especially pronounced at lower effort levels, where effort is the setting that trades capability for speed and cost.